# How to Call Claude in Microsoft Foundry from Ruby

The Anthropic Ruby SDK reaches Claude in Microsoft Foundry through a dedicated class, `Anthropic::FoundryClient`. Its interface matches `Anthropic::Client`, with two gaps: Foundry does not serve the Models API or the Message Batches API.

**1. Build the client.** Give it the name of your Foundry resource and an API key.

```ruby
anthropic = Anthropic::FoundryClient.new(
  resource: "example-resource",
  api_key: "my-foundry-api-key"
)
```

Both arguments have environment defaults. `resource` falls back to `ENV["ANTHROPIC_FOUNDRY_RESOURCE"]`, and `api_key` falls back to `ENV["ANTHROPIC_FOUNDRY_API_KEY"]`.

**2. Confirm the endpoint.** The resource name determines the address: requests are sent to `https://{resource}.services.ai.azure.com/anthropic/`. For the client above, that is `https://example-resource.services.ai.azure.com/anthropic/`. If your traffic has to go to a different endpoint, supply `base_url`, or set the `ANTHROPIC_FOUNDRY_BASE_URL` environment variable, in place of `resource`.

**3. Send a message.** On this client, the `model` argument is the name of your Foundry deployment. The example assumes a deployment called `claude-sonnet-5-6`, so substitute your own name if it differs.

```ruby
message = anthropic.messages.create(
  model: "claude-sonnet-5-6", # the name of your deployment
  max_tokens: 1024,
  messages: [{role: "user", content: "Hello, Claude"}]
)
```

**4. Allow memory for uploads.** Foundry requires a `Content-Length` on requests. For that reason, `Anthropic::FoundryClient` does not stream a file upload or a skill upload. It keeps the upload in memory for as long as it is being sent, so a process that uploads large files needs room to hold them.